**Q: With a rate still missing, I figured quote-build in Claude for Manufacturing either hides past sales of the part or uses them as a stand-in unit price. Which is it?**

Neither. While a required labor, burden or margin rate is unset, the quote-build skill lists prior sales as history only, one order per line. Those orders are never extended by the requested quantity, meaning an old sell price is not multiplied out to a total for the new job, and they are never headed "unit price." The estimator can still see what was sold before. The restriction exists because last year's sell price times the quantity is a price reached by a side door, and the skill expects that such a figure gets quoted once it is on the page.